Inspecting an agent session, reading its token counts and list cost, and debugging unexpected agent behavior are all beta capabilities, whether you build on the Claude API or on Claude Platform on AWS. They are part of Claude Managed Agents, which is listed as beta on each of those two platforms. The beta header that identifies the feature is `managed-agents-2026-04-01`.